`for events, err := range runner.AllStreaming(ctx)` is the outer loop for a streaming tool runner (beta) in Claude's Go SDK. Each pass supplies the event stream of one API call. Ranging over `events` in turn supplies single events. Both `range` statements return an `err`, and the code tests it in both places before going on. The `runner` is built with `client.Beta.Messages.NewToolRunnerStreaming`.

```go
for events, err := range runner.AllStreaming(ctx) {
	if err != nil {
		log.Fatal(err)
	}
	for event, err := range events {
		if err != nil {
			log.Fatal(err)
		}
		fmt.Println(event)
	}
}
```